Turning tools on or off without breaking context caching was one of two gaps identified for sampling requests in the Model Context Protocol (MCP), which servers use to obtain model output via the client; the suggested feature for it was called `allowed_tools`. The other gap was cache awareness in sampling. Both were written up as possible later work and excluded from the accepted design. SEP-1577, Sampling With Tools, created on 2025-09-30, grouped the pair under the name cache friendliness updates.